Every quarter, the developer of a beekeeping logbook assistant refreshes the secret material inside the app's Azure Key Vault key, then asks an admin to log in to the Claude Console and save the workspace settings again "so Claude picks up the change." That second step does nothing useful and can be dropped.

The key in question is a customer-managed key (CMEK): a key kept in the company's own key management service, which Anthropic uses to encrypt the workspace's data. Access comes through Enterprise Frontier Safeguards (in beta) or Enterprise Data Controls. On Claude Platform, rotating key material within the same key is supported and needs no change in the Claude Console. The workspace stays attached to the key it already has.

This holds only for rotation inside one key. Attaching a key is permanent, so adopting a different key means creating a new workspace.